A runbook for a drone-mapping product has a single line that reads "rotate the GitHub secret". The engineer assigned to automate it in Go finds that the agent's session was configured with GitHub access in two places and is unsure which one the line means.

A Claude Managed Agents session that works with GitHub can hold two credentials, each configured separately. The first is the credential for the GitHub MCP server. It lives in a vault, a store of credentials that the session references through `VaultIDs`. The second is the `AuthorizationToken` on the `OfGitHubRepository` resource, the entry in `Resources` that mounts the repository.

Each has its own rotation call in the Go SDK. `client.Beta.Vaults.Credentials.Update` rotates the vault credential and takes `credential.ID`. `client.Beta.Sessions.Resources.Update` rotates the repository token and takes the resource's ID. The runbook therefore needs two lines.